After carefully undoing a test change, an engineer at a courier company expects the route-lookup call to succeed. The session's deployment log shows an `answer` of `invalid_client`, and he starts re-importing keys on a hunch.

Time is worth checking before that. His self-hosted Claude Managed Agents deployment signs workload authorization grants, and a Keycloak realm accepts them as the authorization server. That arrangement requires the clocks on Keycloak and on the deployment's servers to differ by less than 30 seconds.

When a call that must work gets an `answer` of `invalid_client` or `invalid_grant`, the clocks can be the cause. They are a possible cause and not the only one: changing the client's **Custom audience mapping** value also yields `invalid_grant`. He compares the time on the Keycloak host with each deployment server and brings the difference under 30 seconds.